**Cleaning up fully in the Zoom Contact Center SDK**

Full cleanup of a Zoom Contact Center integration takes more than ending the chat, video or scheduled callback. Platform-specific steps are needed too: `logout` or `logoff`, and the release/uninitialize APIs. Calling an end action alone, whether `endChat`, `endVideo` or `endScheduledCallback`, should not be confused with releasing the service. The partner-built Zoom plugin in Anthropic's knowledge-work-plugins repository makes this distinction in the cleanup step of its Contact Center 5-Minute Preflight Runbook.